Coordination among AI agents can emerge from the agents themselves instead of being imposed on them. In that kind of design, autonomous agents talk to one another as peers, work out their roles dynamically and apply distributed intelligence to a problem. The labels "swarm" and "federated" are sometimes used for it. Anthropic's guide "Building Effective AI Agents" classifies this collaborative pattern as the decentralized form of multi-agent system.